**Which memory problems should agent instructions anticipate?**

Instructions that tell a Claude Managed Agents (beta) agent how to react to memory errors in a self-hosted sandbox have a single case to cover. Mount failures, background-sync failures and conflicts are logged by the worker and never delivered to the agent. What the agent can actually receive is a tool error after attempting to modify a file in a protected store's directory, which `write` and `edit` return when the store's access is `read_only`.